**Q: Two small things I can't work out when filling a template with Anthropic's pitch-deck skill: which text colors count as readable, and how wide should the footnote box be?**

On color, the pitch-deck skill in Anthropic's financial-services repository requires sufficient contrast between text and background and gives examples in both directions. White or light text suits dark blue, dark green or black backgrounds. Black or dark text suits white, light gray or light yellow backgrounds. Footnote width falls under the requirement that all content stay within the slide edges, and it depends on aspect ratio: about 32.5cm for a 16:9 slide and about 24cm for a 4:3 slide.